**Q: We have dozens of contracts renewing each quarter and tables get long. Is there a better view in renewal-tracker?**

Yes, there is a dashboard. The renewal-tracker skill in the commercial-legal plugin of Anthropic's claude-for-legal repository tells Claude to offer one when the renewal register has more than about 10 renewals in the reporting window, and also any time the user asks for it. The offer is shaped for renewals and has three parts: counts by urgency tier (the red, orange and yellow bands that group deadlines by days remaining), a timeline of cancel-by dates, and a sortable register showing each counterparty, renewal date, annual dollar value and owner. With fewer renewals in the window, you can still get it by asking.